An application on Claude Sonnet 5.5 injects a reminder each turn and strips it later, and it also round-trips messages lossily through its own types. Both habits invalidate earlier reasoning under Claude API preserved thinking. The migration report gives each habit its own diff, numbered by order of application and accompanied by the share of broken conversations before and after. A status label completes each entry, chosen from *needs an eval*, *proposed* and *applied and measured*. The list sits under the heading "Changes".